**Q: Last step of `/debug` in Anthropic's Engineering plugin: just a patch and done?**

No, the last step covers more than the patch. Step 4 of the `/debug` skill, named Fix, tells Claude to propose a fix together with an explanation. It also has Claude consider side effects and edge cases, and suggest tests to prevent regression, meaning tests that catch the bug if it returns. Fix follows Reproduce, Isolate, and Diagnose in this knowledge-work-plugins skill. In the resulting Debug Report, the Fix part lists the code changes or configuration fixes needed, and the Prevention part lists a test to add and a guard to put in place.